# Design note: one server definition for Claude for Desktop and a Spring AI client

**Goal.** Describe the Spring AI Java MCP weather server once and use that description from two places: Claude for Desktop and our own Java client application. MCP is the Model Context Protocol. The server uses version 2025-11-25, so clients that support only 2026-07-28 cannot connect.

**The shared file.** Claude for Desktop keeps its servers in `claude_desktop_config.json`. Windows stores it at `$env:AppData\Claude\claude_desktop_config.json`, Linux at `~/.config/Claude/claude_desktop_config.json`, and macOS at `~/Library/Application Support/Claude/claude_desktop_config.json`. Whoever sets up a machine creates the file if it is missing.

**The entry.** This is the Windows form:

```json
{
  "mcpServers": {
    "spring-ai-mcp-weather": {
      "command": "java",
      "args": [
        "-Dspring.ai.mcp.server.stdio=true",
        "-jar",
        "C:\\ABSOLUTE\\PATH\\TO\\PARENT\\FOLDER\\mcp-weather-stdio-server-0.0.1-SNAPSHOT.jar"
      ]
    }
  }
}
```

The key `spring-ai-mcp-weather` names the server. The `command` and `args` values together form the launch line, `java -Dspring.ai.mcp.server.stdio=true -jar` plus the JAR. That last argument has to be an absolute path, and on Windows its backslashes are doubled in the JSON.

**The client application.** We do not construct an `McpClient` by hand. A new boot starter application takes the MCP Client Boot Starter as a dependency:

```xml
<dependency>
    <groupId>org.springframework.ai</groupId>
    <artifactId>spring-ai-starter-mcp-client</artifactId>
</dependency>
```

One property points it at the desktop configuration:

```properties
spring.ai.mcp.client.stdio.servers-configuration=file:PATH/TO/claude_desktop_config.json
```

**Result.** When the client application starts, auto-configuration generates MCP clients from the same file that Claude for Desktop uses.